Volunteers organizing a neighborhood street fair have a small Ruby script that asks Claude about the forecast and booth counts. Its author defined two `Anthropic::BaseTool` subclasses, `GetWeather` and `CalculateSum`, and wants to print the entire run to the terminal to see what happened.

The Ruby SDK's tool runner, a beta Claude Platform feature that executes tools when Claude calls them, takes instances of those classes, so each one is created with `.new`:

```ruby
client = Anthropic::Client.new
runner = client.beta.messages.tool_runner(
  model: Anthropic::Model::CLAUDE_OPUS_5_6,
  max_tokens: 1024,
  tools: [GetWeather.new, CalculateSum.new],
  messages: [
    {role: "user", content: "What's the weather like in Austin? Also, what's 18 + 24?"}
  ]
)

all_messages = runner.run_until_finished
all_messages.each { |msg| puts msg.content }
```

`run_until_finished` returns all messages, not one final message, which suits a full printout. The last line writes the content of each.